Cache invalidation for structured outputs grammars is triggered by a change to the structure of the JSON schema. On Claude Mythos Preview and on models versioned 5.5 or lower, the Claude API caches the grammar that it compiles from a schema such as this one:

```json
{
  "type": "object",
  "properties": {
    "name": { "type": "string", "description": "Full name" }
  },
  "required": ["name"],
  "additionalProperties": false
}
```

Adding an `email` property alters the structure and invalidates the cached grammar. Editing only the `description` text, from "Full name" to "Customer's full name" for instance, leaves the cache valid.